Restarting the Office app is the fix when a member's Claude add-in hasn't picked up a setting that an admin changed. It's worth waiting first, because an online add-in normally receives an update in roughly 10 minutes. That timing describes how settings travel to Claude for Microsoft 365, in Excel, PowerPoint, Word, and Outlook, from the Enterprise Admin Console.